Subagents in a coordinator's session run as the session's IAM role when you use Claude Managed Agents on Amazon Bedrock (beta). Each agent names a role in its `execution_identity` field when it is created, but a subagent does not run as its own agent's role inside a coordinator's session.